**Q: New to Linked billing here. Where's the column telling me whether we or the customer covered a request? I can't spot one in the analytics results.**

It doesn't exist. The Usage and Cost Analytics API has neither a field nor a filter for who paid. You can infer it on the cost endpoint from two fields: `amount` is 0 for a request that your customer pays for, while `list_amount` carries the list price either way.

A row with an `amount` of 0 and a `list_amount` above 0 usually means that the customer paid for everything in that row. "Usually" matters here: treat the pattern as a strong sign and not as proof, and word any label in your reports accordingly. Linked billing is part of Claude Platform OAuth, a Beta Service.